**New to this. How does Claude tell my browser code *where* to click?**

Claude's browser use tool (`browser_toolset_20260801`) passes a `target` object to member tools that act on a location, and the object comes in two shapes. A `CoordinateTarget` has `type` set to `"coordinate"` and integer `x` and `y` fields measured in viewport pixels. A `RefTarget` has `type` set to `"ref"` and a `ref` field naming an element that an earlier `read_page` or `find` call returned, as in `{"type": "ref", "ref": "ref_2"}`. Branch on `type` in your handler, as this Python stub does:

```python
def click(target):
    if target["type"] == "ref":
        return f"clicked {target['ref']}"
    return f"clicked at ({target['x']}, {target['y']})"
```

A real handler performs the click in your browser automation before returning.